Two real-estate agents press the same "Enlarge" button in Samuel's property-comparison app. One sees it dock beside the chat. The other, working in a narrow browser window, sees it fill the chat area. Samuel gets a bug report.

This is how Claude handles an MCP App view, one rendered instance of the app's UI, when its click handler calls the MCP Apps SDK method:

```ts
await app.requestDisplayMode({ mode: "fullscreen" });
```

After a recent click or key press in the view, Claude opens it in the side panel. Where the side panel can't open, such as in a narrow window or in a browser without `Element.moveBefore`, the view opens full screen if Claude offers that mode. Claude reports `fullscreen` in both places, so Samuel should base the layout on `hostContext.containerDimensions`, the container's size in pixels.